**What the `Vertex` client covers, and what it does not**

`Anthropic\Vertex\Client` covers exactly one of the two offerings of Claude Models on Google Cloud: the Google managed one. The Anthropic PHP SDK creates it with a static constructor, `Anthropic\Vertex\Client::fromEnvironment()`. The Anthropic managed offering is outside its scope. That offering has a separate class, `Anthropic\GoogleCloud\Client`, which is in beta.